The `cold-start-interview` skill of Anthropic's Commercial Counsel plugin (`commercial-legal`, in anthropics/claude-for-legal) asks about the user's practice setting once, early in the interview, so that the escalation questions in Part 3 branch correctly. The user chooses among solo or small firm with no hierarchy, midsize or large firm, in-house, government/legal aid/clinic, and "My practice doesn't fit any of these." Claude records the answer on a `**Practice setting:**` line in `## Who we are` of the practice profile, the plugin's `CLAUDE.md` file describing the team's practice.